**Everything works at first, but my agent on a self-hosted Claude Managed Agents server loses access to an OAuth-protected service once the token expires. Shouldn't it refresh?**

Refreshing depends on one piece of configuration. On a self-hosted Claude Managed Agents server, OAuth token refresh needs the host of the token endpoint to be allowed. Without that, the agent keeps working on its current token and then loses access when the token expires, which fits what you're seeing.

Find the token endpoint used for the refresh and allow its host on your server. Because the problem appears only at expiry, check this for each agent that relies on OAuth when you move an application over from the hosted service.